Users of Claude Desktop on 3P, the third-party deployment, can run local stdio MCP servers added in Developer settings unless an administrator says otherwise, since the controlling boolean is `true` by default. Disabling it reaches further than Developer settings: the local MCP servers of most plugins stop too. Where Claude Code managed settings are present, those usually take precedence unless `parentSettingsBehavior: merge` is in place. The key, available from 1.2581.0 under the label "Allow local MCP servers", is `isLocalDevMcpEnabled`.